`anthropic.claude-haiku-4-5` is the model ID listed for Claude Haiku 4.5 under Amazon Bedrock, and it is not the model's only Bedrock ID. A second one, `global.anthropic.claude-haiku-4-5-20251001-v1:0`, applies to the `bedrock-runtime` endpoint, which exposes the InvokeModel and Converse APIs. The short ID carries no date. The long one includes the date `20251001` along with a `global.` prefix and a `-v1:0` suffix. Both identify the same model, Claude Haiku 4.5.